Infrastructure scripts for a pharmacy-shelf label writer on an Azure VM Scale Set build the Claude login settings from memory: the Microsoft login address without its `/v2.0` ending, and `api://<APP_ID>` as the audience. Both look close enough, and the token exchange is refused.

Workload Identity Federation (WIF) with Microsoft Entra ID compares two claims exactly. The token's `iss` has to be identical to the `issuer_url` of the registered federation issuer, and its `aud` has to be identical to the `audience` in the federation rule. For v2.0 tokens the values are:

- `issuer_url`: `https://login.microsoftonline.com/<TENANT_ID>/v2.0`
- `audience`: `<APP_ID>`, the client ID GUID of the app registration that represents the Claude API

The `api://<APP_ID>` form is the resource that the workload requests from Azure's token endpoint. Copy both values from a decoded token, and check `ver`, since a `1.0` token needs different settings.